A consultant at a small firm already records client calls and keeps notes in Wispr Flow. She also drafts proposals with Claude, and she wonders whether the two can share material so that Claude knows what was said on her calls.

They can. Wispr Flow has a listing in the Claude marketplace, at claude.com/marketplace/plugins/wispr-flow. The listing describes it with this line: "Your meetings, notes, and tasks from Wispr Flow — now native context for Claude." Claude can then draw on what she has captured in Wispr Flow when it answers her.

To set it up, she opens the listing page and chooses "Add to Claude," which opens in a new tab. After Wispr Flow is connected, her meetings, notes and tasks from Wispr Flow are available for Claude to work with.